Pick bucket names and locations with care when setting up Enterprise Frontier Safeguards (EFS) as a platform on Claude models on Google Cloud (Google managed), a beta offering. Both are permanent once the Cloud Storage bucket exists, and the name has to be globally unique. Ahead of creation, every project due to contain a bucket or an encryption key needs three services on. The command that enables them is `gcloud services enable storage.googleapis.com cloudkms.googleapis.com iam.googleapis.com --project=BUCKET_PROJECT_ID`.